`model`, `max_tokens` and `messages` are the required parameters of a Claude API request, and each has a condition to verify before the request is sent. `model` must be a valid model ID. `max_tokens` must be a positive integer. `messages` must be an array with at least one entry. Checking the request structure in this way is the fix for HTTP 400 `invalid_request_error`, an error that is not retryable.